**`BrowserCoordinateTarget` (Claude Messages API)**

`BrowserCoordinateTarget` is the object that the Claude Messages API's browser toolset uses for a point in the browser viewport. Its units are viewport pixels, and its frame is the same as that of a full-viewport screenshot. The object has three fields: `type`, which is always `"coordinate"`; `x`, a number of pixels from the left edge of the viewport; and `y`, a number of pixels from the top edge. Both numbers have a minimum of 0.

```json
{ "type": "coordinate", "x": 640, "y": 360 }
```